**First week with Claude Managed Agents. What keys go into the PHP array that describes a GitHub repo for a session?**

A repository entry has four keys: `type`, `url`, `mount_path` and `authorization_token`. The type is `github_repository`, the URL points at the repo, the mount path says where it is mounted, and the token is your GitHub token. In the Managed Agents beta, the entry goes in the `resources` array of `$client->beta->sessions->create`.

```php
$session = $client->beta->sessions->create(
    agent: $agent->id,
    environmentID: $environment->id,
    asyncTools: ['type' => 'enabled'],
    vaultIDs: [$vault->id],
    resources: [
        [
            'type' => 'github_repository',
            'url' => 'https://github.com/org/repo',
            'mount_path' => '/workspace/repo',
            'authorization_token' => 'ghp_your_github_token',
        ],
    ],
);
```